A paralegal is handed a launch memo full of case names and statute references and told to make sure they hold up. He wants to know how far to trust them and where to begin.

The default memo template in the launch-review skill, part of the product-legal plugin in Anthropic's claude-for-legal repository, ends with a "Citation check" section written for this job. It warns that any cases, statutes, regulations or enforcement actions in the review were generated by an AI model and have not been verified against a primary source, and that fabricated or misquoted citations can steer the business wrong.

Before a citation is relied on in a launch decision, it should be checked in a legal research tool (Westlaw, CourtListener or the firm's research platform) for accuracy, good law status and current enforcement posture. Citations tagged `verify` carry higher fabrication risk, so he should check those first.